A real estate investor opens a draft workbook on a property portfolio and finds a dollar sign in front of the square footage and the employee count. Neither figure is money, and he asks how such rows ought to look.

Rule 2 of the datapack-builder skill in Anthropic's Investment Banking plugin applies to operational data, which it describes as counting things. These values use number format with no $ sign. The trigger words are Units, Stores, Locations, Employees, Customers, Square Feet, Properties and Headcount.

```
Format:    #,##0
Negatives: (123)
```

The format includes commas, and a negative count appears in parentheses so that it is consistent with the rest of the table. For his portfolio, the square feet, properties and employees rows all take `#,##0` and lose the dollar sign.